**Q: My integration has to run for days. How does the Zoom plugin's sample WebSocket client cope with the access token running out?**

It renews the token ahead of time and opens a new connection. The example `ZoomWebSocketClient` in the Zoom plugin (partner-built, in Anthropic's knowledge-work-plugins repository) sets a timer for 5 minutes, or 300000 ms, before the access token expires:

```javascript
scheduleTokenRefresh() {
  const refreshIn = this.tokenExpiry - Date.now() - 300000; // 5 min before expiry
  setTimeout(() => this.refreshToken(), refreshIn);
}

async refreshToken() {
  await this.getAccessToken();
  // Close and reconnect with new token
  this.ws?.close(1000);
  await this.connect();
}
```

When the timer fires, `refreshToken()` gets a new token, closes the existing socket with code 1000 (normal closure), and calls `connect()` again. The new connection's `open` handler calls `scheduleTokenRefresh()`, so the next refresh gets scheduled as well.